**After the output goes back, two things can happen**

Once an application has returned a shell command's output to the Claude API in a `tool_result` block, Claude has two possible moves. It can request another command in the same session, which begins a new round trip, or it can answer in text. That choice is the fourth step of a cycle whose earlier steps are Claude sending a `tool_use` block with a `command`, the application running it in its bash session, and the application reporting the output. The cycle describes each call to the bash tool, version `bash_20250124`.